**Troubleshooting Financial Analysis Prompts in Claude**

These entries apply when Claude retrieves data through financial integrations such as Daloopa or Kensho.

**The analysis goes off track because a metric is missing.**
*Cause:* The prompt asked for data that does not exist or that the current integrations do not provide.
*Fix:* Ask what is available for that company before building on it, for example, "What operational metrics does Daloopa have for Spotify?"

**The request fails or the result is unusable.**
*Cause:* The volume is too large. "Get all available historical data for the entire S&P 500" is likely to end this way.
*Fix:* Narrow it to a peer group with set metrics and a set period, such as revenue and EBITDA margin over the last 8 quarters for CRM, NOW, WDAY, TEAM and ZM. As a general guideline, keep detailed analysis to 3-5 companies, ask for specific line items instead of entire financial statements, and choose a date range that fits the question instead of the full history.

**The output is long and the relevant figures are buried.**
*Cause:* The integrations can pull hundreds of metrics across many years. Asking for everything costs time, raises processing complexity and blurs the focus.
*Fix:* Decide the objective first, then request only the data that directly supports it.

**Claude gives a verdict that cannot be checked.**
*Cause:* A one-shot prompt like "Compare these 5 companies and tell me which is best" hides the data and the logic.
*Fix:* Split the work into steps. Have Claude pull the price-to-earnings (P/E) ratios first and show them before moving to the next metric. Each pause lets you verify data, check calculations and adjust the method, which is particularly valuable with multiple data sources or calculations that build on each other.